With his test iPhone left at the office, a developer of a hiking-trail narrator spends the evening in the Simulator. The app's keyless connection to Claude, which worked on the phone that morning, now can't authenticate.

Nothing is misconfigured. The keyless method is App Attest, which has Apple verify a genuine installation of an iOS or macOS app before Anthropic issues a token for the Claude API. App Attest requires a physical device. The Simulator cannot perform it, and neither can hardware without a Secure Enclave.

For Simulator work, he authenticates to the Claude API with an API key instead, and he returns to App Attest when running on a physical device that has a Secure Enclave. App Attest is used through the Claude for Foundation Models Swift package, which is in beta and requires the OS 27 betas.